**Q: Our team runs Claude Code through a proxy. I used to get a wall of HTML after "Request rejected (429)", and now it says only "Too Many Requests". Where does that text come from?**

It comes from something between Claude Code and the API. When a proxy, load balancer, or gateway answers with its own HTML 429 page, Claude Code puts that page's title after the `·` in the error, provided the page has a title. `Too Many Requests` is one example:

```text
API Error: Request rejected (429) · Too Many Requests
```

The wall of HTML was the older behavior. Before v2.1.281, Claude Code printed the whole page's markup after the `·`. In both forms, the error means that requests are being limited.